**Q: Quick check before I write config I don't need: chat, captions, polls and so on are already switched on when I embed a full-page Zoom meeting, right?**

A: Right. In Client View, the full-page integration of the Zoom Meeting SDK for Web, all five feature toggles of `ZoomMtg.init()` default to true, as listed in the Zoom plugin's zoom-meeting-sdk-web skill. They are `isSupportChat` for chat, `isSupportCC` for closed captions, `isSupportBreakout` for breakout rooms, `isSupportPolling` for polling, and `isSupportQA` for Q&A in webinars. Each is a boolean, so you only need to write one out when you want a value other than the default. For example, this call sets polling and breakout rooms to false and leaves the other three alone:

```javascript
ZoomMtg.init({
  leaveUrl: 'https://yoursite.com/meeting-ended',
  isSupportPolling: false,
  isSupportBreakout: false,
});
```